`tscc_historical_pricing_summaries` is the LSEG tool that `/research-equity` uses for detail on recent price action. In the partner-built LSEG Financial Analytics Plugin, kept in Anthropic's financial-services repository, the command calls it with two settings:

```
interval: "P1D"
tenor: "3M"
```

From the response it extracts daily OHLCV data (open, high, low, close and volume), along with volume trends and recent momentum.